# Distributions and correlations in the data-visualization skill

A distribution describes how the values of one variable are spread, while a correlation describes how variables move together. The `data-visualization` skill, which ships in the Data Analyst plugin of Anthropic's knowledge-work-plugins repository, assigns different charts to each.

For a distribution, the skill's best chart is the histogram, which counts values in intervals called bins. Box plots serve when groups are being compared, and violin plots and strip plots are further alternatives. The skill's matplotlib pattern uses 30 bins, white edges and `alpha=0.8`, then draws two dashed vertical lines, red for the mean and green for the median, whose values appear in the legend. `PALETTE_CATEGORICAL[0]` is the first color of the skill's categorical palette, `#4C72B0`.

```python
ax.hist(df['value'], bins=30, color=PALETTE_CATEGORICAL[0], edgecolor='white', alpha=0.8)

mean_val = df['value'].mean()
median_val = df['value'].median()
ax.axvline(mean_val, color='red', linestyle='--', linewidth=1.5, label=f'Mean: {mean_val:,.1f}')
ax.axvline(median_val, color='green', linestyle='--', linewidth=1.5, label=f'Median: {median_val:,.1f}')
ax.legend()
```

With correlation, the number of variables decides. Two variables belong on a scatter plot, and a bubble chart extends it by encoding a third variable as size. Many variables belong in a heatmap of the correlation matrix, or else in a pair plot.

Two warnings bear on charts of several variables. The skill's verdict on 3D charts is "Never", because they distort perception and add no information. Dual-axis charts, which place two scales on one plot, are to be used cautiously, as they can mislead by implying correlation. When one is used, both axes must be clearly labeled.